# Comparison: what Claude Code runs in place of a blocked model

When the `availableModels` allowlist in managed or policy settings excludes a model, Claude Code often keeps working on a different one. The replacement depends on what asked for the model.

**A family alias.** On the Anthropic API and Claude Platform on AWS, an `opus`, `sonnet`, `haiku`, or `fable` alias whose usual model is blocked moves to the newest version of that family the list permits, with a notice naming both models. Under `["sonnet", "claude-opus-4-6"]`, `--model opus` and `/model opus` both give Claude Opus 4.6. With no permitted version in the family, the alias is rejected or replaced like any other blocked value. Before v2.1.205, that was the outcome even when an older version was permitted.

**A subagent or teammate override.** The replacement is a fallback model, and the request doesn't fail. Interactive sessions warn about a top-level subagent's substitution, whereas a teammate's fallback goes unreported. A blocked family alias takes the newest permitted version where that substitution operates. Before v2.1.222, it fell back like other blocked values on every provider.

**The `model` frontmatter of a skill or command.** An override that stays blocked is ignored in favor of the session model, or handled by the subagent rules if the skill or command runs in a subagent. Preventing it from running on an excluded Default model requires `enforceAvailableModels` too.

**A switch Claude Code makes on your behalf.** Unlisted entries are dropped from fallback model chains. A plan-mode upgrade to an excluded model uses an allowed version or remains on the session's model. Automatic model fallback lands only on an allowed model or your Default model.